Claude Code's npm package relies on a postinstall step, a script that runs after installation, to put the native binary in place. npm 12 does not run that step unless the npm config allows it, yet the install or update still finishes. To find out whether this happened, run `npm --version` and look for a number that begins with `12`. The visible symptom on Windows is a shell that can't run `claude`; on macOS and Linux it is the line `Error: claude native binary not installed.`